**Q: When doc-extract gives me its JSON, how can I tell which tool really pulled the text out of my file?**

Look at the `method` field. In the output of the doc-extract skill from Anthropic's Claude for Healthcare plugin, `method` names the extractor that actually produced the text. It takes one of four values: `liteparse`, `pdftotext`, `rtf-to-text` or `passthrough`. The output shape lists them together:

```json
{ "text": "...", "method": "liteparse | pdftotext | rtf-to-text | passthrough", "pages": 12 }
```

The field is informative for PDFs, which doc-extract can process either with liteparse or through its `pdftotext` fallback. A PDF result showing `pdftotext` came from the fallback.